**Secrets in Claude Tag Bundle credentials cannot be read back**

A secret supplied for a Claude Tag Bundle credential never appears in any response of the beta organization API. It is also not tested against the service at the time the credential is added, so a stored credential is no proof that the secret works. The credentials themselves can still be inspected without their secrets: List Bundle Credentials shows them newest first by `created_at`, and a single one comes from Get Bundle Credential:

```
GET /v1/organizations/claude_tag/bundles/{bundle_id}/credentials/{credential_id}
```